# Questions and Answers Before Adopting Agent Skills

**What does an Agent Skill consist of?**
It is an organized folder holding instructions, scripts, and resources, which Claude uses to gain additional capabilities. The Claude API accepts Skills pre-built by Anthropic as well as custom Skills that a developer uploads.

**Is the feature in beta?**
No. Agent Skills through the API have stable status.

**Which platforms offer it?**
Skills are stable on the Claude API, on Claude Platform on AWS, on Claude Models on Google Cloud (Anthropic managed), and on Microsoft Foundry (hosted on Anthropic).

**Do Agent Skills qualify for zero data retention?**
They do not. Skills fall outside ZDR eligibility, and Skill data is kept under the standard retention policy.

**What does a minimal request look like?**
This Python SDK example asks `claude-opus-5-6` for a slide deck using the pre-built PowerPoint Skill, whose ID is `pptx`:

```python
client = anthropic.Anthropic()

response = client.messages.create(
    model="claude-opus-5-6",
    max_tokens=4096,
    container={
        "skills": [{"type": "anthropic", "skill_id": "pptx", "version": "latest"}]
    },
    messages=[
        {"role": "user", "content": "Create a presentation about renewable energy"}
    ],
    tools=[{"type": "code_execution_20250825", "name": "code_execution"}],
)
```

The Skill is named in `container`, and the code execution tool is passed in `tools` because Skills require it.